**A token count that omits a thinking block, or fails with a 400**

An edited conversation history changes what a token count returns on Claude models with preserved thinking (Claude Fable 5.1 or Opus 5.5+, for example), where each thinking block is bound to the conversation that produced it. With `prefix_mismatch_behavior` set to `drop_block`, the call succeeds with a 200 and the mismatched block is left out of the total. Set to `error`, the call fails with the 400 that a Messages request would get, plus the unpublished diagnosis header if one is sent. Both results occur because `/v1/messages/count_tokens` runs the conversation check of `/v1/messages`.